MCP tunnels have a typical use: search over an internal knowledge base. The knowledge base has a Model Context Protocol (MCP) server, but that server is private. A tunnel gives Claude a path to it so that Claude can search the content, and your firewall needs no inbound rules because the tunnel's connections start inside your network. On Claude Platform the feature is in research preview; in Claude Enterprise it is available.